Three skills together cover the full path of building an MCP server for Claude in one Anthropic plugin. One plans the server and routes the work (`build-mcp-server`), one adds in-chat UI widgets (`build-mcp-app`), and one bundles a local stdio server for installation (`build-mcpb`). The plugin that ships all three is `mcp-server-dev`, in the `anthropics/claude-plugins-official` repository.